When a data type has no key in an organization's retention map and there is no `all` key, administrators have no organization-level period in force for it, yet Anthropic's service defaults can still govern that data. An `all` key stands alone and spans every type. Data kept without a time limit is marked `indefinite`, while a `fixed` window counts a `duration` in `day` or `month` units (its `timescale`) from an item's last activity. The Compliance API's effective organization settings response carries this map in `data_retention_periods`, whose type is `data_retention`.